# Stewardship of MCP processes and community values

The community values of the Model Context Protocol (MCP) and the processes by which the project is governed have a working group looking after them. Its work is to refine them, document them, and steward them. Sarah Novotny leads it, and its place on Discord is `#governance-wg`. This is the MCP Governance working group.